Code Review provides automatic reviews on GitHub pull requests. It integrates directly with the repository and posts its findings as inline PR comments, with no CLI step involved. That sets it apart from `claude ultrareview`, the Claude Code subcommand for the research preview ultrareview cloud review, which has to be run from the command line by a person, a script, or a CI job.